**Expected an MCP tool result, got a stop reason**

A request includes MCP tools and server tools, but the Claude API response ends on `schema_enforcement_failed` in place of running them. This can happen under two conditions together. One is that a strict tool call (`strict: true`) failed to match its schema or named a client tool outside the request. The other is that the request is governed by Inference hooks. Such a response is discarded, calls included.